**`nbf`, `jti`, `auth_time` and `nonce` in sign-in with Claude**

These four claims belong to the ID token, the signed JWT issued at sign-in in signing in with Claude, a beta service on Claude Platform. `nbf` is the time before which the ID token isn't valid. `jti` is a unique ID for the token. `auth_time` is the time the person last authenticated to Claude. `nonce` repeats the value that the app sent in the authorization request and is absent if none was sent. A token from a refresh has no `nonce` or `auth_time`.